**I thought the Claude API cost report allowed a 31-day range. Can't I get a full week at per-minute resolution in one request?**

Not at that granularity. On `GET /v1/organizations/analytics/cost`, 31 days is the general maximum, but a request with `time_bucket_width="1m"` may span at most 24 hours. That drops to 6 hours when `group_by[]` includes `claude_project_id` or a tag such as `tags.claude_project[cost_code]`. For a week of minute-level data, split the range into several requests, each with its own `starting_at` and the `ending_at` that bucketing requires.

The endpoint is a beta that needs `anthropic-beta: analytics-usage-cost-2026-08-24` and either an Admin API key or the `read:analytics` scope. Organizations with HIPAA readiness enabled receive a 400 error.